**Do I need to tell the agent to redo its setup at the start of each turn? It spends a while installing dependencies. This is Claude Managed Agents.**

Not while the sandbox state is still preserved. Each time a session goes idle, Claude Managed Agents (in beta) takes a checkpoint of the session's sandbox. The checkpoint holds the full sandbox state: the filesystem, the installed packages, and any files that the agent created. Those dependencies are therefore still in place when you send the next `user.message`.

There is a time limit to plan around. The state is kept for only 30 days, counted from when the sandbox was created. Using the session does not extend that window, so a busy session and a quiet one reach the limit after the same 30 days.